Seeing `/memories` at the front of a path doesn't prove that the path is safe. In `/memories/../../secrets.env`, the two `..` segments each climb one folder, ending at a secrets file outside the notes area. An application that uses whatever path Claude sends through the memory tool in the Claude API would then expose unrelated files to being read, altered or removed. Escaping a folder this way is called path traversal. The defense is to validate each command's path ahead of any file operation, including each of the two paths in `rename`.